**Three ways to let Claude into a remote MCP server**

Priya has built a recipe-planning service. She wants people to reach it from Claude, but she hasn't decided how her server should know who is calling. She is building a remote MCP server, the kind of server that people add to Claude as a connector, and it can admit Claude in one of three ways.

- **OAuth 2.0**: each user signs in to Priya's service with their own account when they connect.
- **A static credential**: Claude sends an API key or bearer token in a request header on every call. On a custom connector, the person adding it enters the credential once.
- **No authentication**: the server accepts requests from anyone who has its URL.

Priya's tools read each cook's saved meal plans, so they must act as the individual user, and OAuth 2.0 fits.